"Feedback synthesis to prioritized themes" is a Claude Academy use case for Claude Cowork, aimed at product teams and listed at about 10 minutes. It walks through pointing Claude at customer feedback, such as survey verbatims, support tickets, sales call snippets and interview transcripts, and having Claude cluster that material into a handful of themes. Each theme is quantified and carries a customer quote. The output is a one-page Voice of Customer brief written for roadmap review.